Sam maintains the observability stack at a software company and notices that Cowork telemetry from some laptops carries prompt text while telemetry from others does not. The Claude Compliance API shows whether the organization has set a rule. In the `GET /v1/compliance/organizations/{organization_id}/settings` response, `cowork_otlp_content_capture` lists the kinds of content that Cowork's OpenTelemetry export may include: `assistantResponses`, `rawApiBodies`, `toolContent`, `toolDetails` and `userPrompts`. Whenever `userPrompts` is listed, `assistantResponses` is listed too.

Sam's code must treat an empty list and null differently. An empty list means no such content may be included. Null means the organization has not saved a list, so each device's own configuration decides, and Cowork's default applies on a device that has none. Null would be consistent with the differences he sees between laptops.